**Production considerations for manual chat compaction**

Manual chat compaction, where a Claude application built on the Anthropic Python SDK replaces its history with a summary, needs adjustments before production use. The Claude Cookbook (November 2025) recommends tailoring the summary prompt to the conversation type, such as brainstorming, technical support or tutoring, and making sure the prompt captures the domain-specific information users care about. It also advises displaying a message like "Summarizing conversation..." so users understand the pause, and using a larger token threshold than a demo would.